**"Sign in when needed"**

"Sign in when needed" is a setting for Claude custom connectors (links to remote MCP, or Model Context Protocol, servers) that use "OAuth" as their sign-in method. Turning it on lets tools that don't need an account work right away. To reach it while adding the connector, open the three-dot menu under Other options. It is part of the setup on Pro and Max plans and of the owner's setup on Team and Enterprise plans.